`sshHostAllowlist` and `disableDesktopLocalSessions` are the two Claude Code managed settings keys that control where Claude Desktop runs Claude Code sessions. The first limits SSH sessions, which run on a remote machine, to approved hosts. The second turns off local sessions, which run on the user's computer. An admin deploys either key, or both together, to each user's computer. These steps are for users who sign in to Desktop with a Claude account.